Rosa's technical writers want to adjust a review helper's instructions without touching application code, so the team keeps the helper as a text file in the repository. One afternoon a writer edits the file for `doc-reviewer` and nothing changes.

The Claude Agent SDK does support this approach: subagents can be defined as markdown files in `.claude/agents/` directories, as an alternative to passing them in code through the `agents` parameter of the `query()` options. When both define an agent with the same name, the programmatic definition takes precedence. A developer had added a `doc-reviewer` entry to `agents`, so that version was used over the writer's file. To let the markdown version apply, Rosa removes or renames the entry in code. For SDK applications, the programmatic approach is the recommended one.